**Plugin vanished for members right after my upload**

*We have content scanning on in Claude Enterprise. I figured the old version keeps serving until a new upload passes its scan. Instead the plugin disappeared for everyone.*

Uploads through the Plugins API never wait for their scan, which runs in the background. On an unpinned organization-owned plugin, your upload is normally served at once. Members then lose the plugin until that version's `content_scan` reads `completed` with `pass` or `warn`; no earlier version fills in.

To avoid the gap, pin the plugin before uploading by choosing the current version with `POST /v1/organizations/plugins/{plugin_id}`. New uploads are then stored unserved, and you read the version for its scan result before promoting it. Pinning is permanent, so later API uploads will need choosing too.